**"Never invent context" in the inbox-manager skill**

The inbox-manager skill in Anthropic's Small Business plugin lists "Never invent context" among the rules that apply to every email reply Claude drafts for a business owner. The skill illustrates the rule with two phrases. Claude is not to write "great to hear from you again" if there is no prior thread with the sender, and it is not to write "hope the install went well" if nothing says that it did.